A graduate student writing simulation code used to copy whole documentation pages out of the browser and paste the text into Claude Code. When he didn't know which page held the answer, he did the searching himself first.

Three Claude Code releases in spring 2025 replaced those steps. Version 0.2.53 (April 2, 2025) added a web fetch tool that let Claude view URLs the user pasted in, so a link was enough. Version 0.2.70 (April 17, 2025) made network commands like `curl` available for Claude to use, and allowed Claude to run multiple web queries in parallel. Version 0.2.105 (May 8, 2025) let Claude search the web, which covered the case where he had a question but no link.